Dmitri logs the effort level of his Claude Code sessions and suspects a bug in his script. On one occasion he picked a level and the log recorded a different one. On another, the log showed his new choice seemingly too early.

His logger is a hook, a command that Claude Code runs at lifecycle events, and it reads `effort.level` from the JSON on stdin. Both oddities fit how that field works. When the model doesn't support the level a user chose, `level` reports the level that actually ran. When a user changes the level, the new value can show in the field before it starts.

The value is one of `"low"`, `"medium"`, `"high"`, `"xhigh"` or `"max"`, and it appears for events with a tool-use context, such as `PreToolUse` and `Stop`, on models with effort. Dmitri can keep the script and treat entries logged right after a change with caution.